Someone on a company's AI ethics committee has written a set of principles and worries about how much extra work each model vendor will take to meet them. Eric Pace, Head of AI at Cox Communications, spoke about his company's experience in Anthropic's June 25, 2026 Q&A. He said a lot of what Cox needs in order to adhere to its responsible AI principles comes out of the box with Anthropic, while with other options "we'd have to go double down on some of that." According to Pace, when Cox teams run their own comparisons, the results back this up. He added: "I've never seen anybody say, 'I was using Claude and I found this other model was better.'" These are Pace's observations about Cox.